A consultant named Tomasz wrote a script that marks a company Plugin as required for everyone. He plans to reuse it for three clients. The first has a Claude Enterprise organization, the second builds on Claude Platform through Claude Console, and the third has HIPAA readiness enabled on its organization.

Only the first client can use the script. It calls the Set Plugin Installation Setting endpoint (`POST /v1/organizations/plugins/{plugin_id}/installation_settings/{target}`), which belongs to the Plugins API, and the Plugins API is available to Claude Enterprise organizations only. Claude Platform (Claude Console) organizations do not have it. Organizations with HIPAA readiness enabled do not have it either. Before promising this automation, Tomasz should ask each client two questions: whether the organization is on Claude Enterprise, and whether HIPAA readiness is turned on.